A Claude skill that already exists can be brought under Terraform management, and the value that identifies it for this purpose is its skill ID. With the Anthropic Terraform provider, you pass that ID to `terraform import` after the address of the resource that will manage the skill, which is an `anthropic_skill` resource:

```shell
terraform import anthropic_skill.example_skill '<skill_id>'
```